**Does Claude look at past incidents before guessing at a cause when it triages a deploy problem with the On-Call Kit?**

That is what the kit instructs. The deploy-rollout triage reference in Anthropic's On-Call Kit (`skills/triage/references/deploy-rollout.md` in anthropics/oncall-kit) has a "Known causes" heading with a single instruction: check `lessons.md` for entries tagged `#deploy-rollout` before theorizing. The tag picks out the entries that belong to this class of incident, which covers symptoms such as stuck deploys, post-deploy regressions, silent deploy notifications, vanished manual fixes and misbehaving rollout ramps. The two files are linked in the other direction too: the reference says it grows by pull request as `lessons.md` entries graduate into it.